**Where's the prompt caching namespace in the Claude SDKs? Autocomplete shows me nothing under beta.**

You don't need one. In both the Python and TypeScript SDKs, prompt caching is available on `client.messages`, without the beta prefix, so you call the standard Messages method, `client.messages.create(...)`, and opt in with `cache_control`. This Python request uses automatic caching, where one top-level field places the cache breakpoint on the last cacheable block:

```python
client = anthropic.Anthropic()

response = client.messages.create(
    model="claude-opus-5-6",
    max_tokens=1024,
    cache_control={"type": "ephemeral"},
    system="You answer questions about board game rules.",
    messages=[{"role": "user", "content": "How does castling work?"}],
)
```

Examples that call `client.beta.prompt_caching` in Python or `client.beta.promptCaching` in TypeScript are outdated.